**How can I make plugin security flagging stricter?**

*We already flag `remote` reach and bad scans through the Claude Enterprise Plugins API. What else is worth adding?*

Two optional tests tighten the job, and you can add either or both.

First, flag any plugin whose `reach` (the summary of how far a version reaches on members' machines and beyond) is something other than `contained`. That brings in `privileged`, `null`, which means unclassified, and any value added later.

Second, flag plugins where `content_scan` or `content_scan.assessment` is `null`, meaning no completed scan is reported. Check your setup before enabling this one: where content scanning is off, it can flag every plugin.